**Q: Anthropic signed off in writing on our own screening criteria for EFS. Do those run before or after the eligibility list? Also, does it matter who the customer actually has an agreement with?**

Your criteria come first. When a platform has criteria that Anthropic approved in writing, it applies them ahead of matching the customer against Anthropic's eligibility list for Enterprise Frontier Safeguards (EFS).

The agreement matters a great deal. EFS eligibility is open only to a customer who has a direct agreement with your platform. Anyone who lacks one can't be eligible, and you treat them as a customer without EFS. The outcomes of the list match, on the list or off it, apply only to customers who have that direct agreement with you.